A product owner's Claude Code plugin bundles several external services, and one command fetches her tasks one at a time. She wonders whether every service connects at launch and how to make fewer requests.

The `mcp-integration` skill in the plugin-dev plugin (anthropics/claude-plugins-official) addresses both in its performance guidance. It says MCP (Model Context Protocol) servers use lazy loading, which means they connect on demand. Not all servers connect at startup, the first tool use triggers the connection, and connection pooling is managed automatically.

For the requests, the skill recommends batching similar ones when possible, using a single query with filters instead of many individual queries in a loop:

```
# Good: Single query with filters
tasks = search_tasks(project="X", assignee="me", limit=50)

# Avoid: Many individual queries
for id in task_ids:
    task = get_task(id)
```